**Missing join tokens in a Zoom Meeting SDK app**

A privilege token alone is not enough to access raw data in the Zoom Meeting SDK: an OBF token authorized by the meeting host is needed as well. The error for that gap is code 503, `MEETING_FAIL_USER_LEVEL_TOKEN_NOT_HAVE_HOST_ZAK_OBF`. When the refusal is about joining anonymously, the remedy is to supply either a ZAK or an OBF token, and the code is 504, `MEETING_FAIL_APP_CAN_NOT_ANONYMOUS_JOIN_MEETING`. These descriptions come from the Zoom plugin's Windows troubleshooting guide for SDK v6.7.2.26830, which groups them under its 2026 enforcement codes for OBF tokens and anonymous joins.